# Four mistaken beliefs about `ant --debug`

The `--debug` flag of `ant`, the Claude API command-line tool, prints HTTP traffic. Several assumptions about it are wrong.

**"It is a feature of the agents commands."** A familiar example is `ant --debug beta:agents list`, which lists the beta agents resource, but the flag belongs to no particular resource or endpoint. Any `ant` command takes it:

```bash
ant --debug models list
ant --debug files upload --file ./report.pdf
```

**"The trace is part of the command's normal output."** The CLI writes the trace to stderr. A pipe or a `>` redirect handles standard output only, so the HTTP lines will not be found there. Capture them with a stderr redirect such as `2> trace.txt`.

**"Turning it on prints my API key."** API keys are redacted. The trace shows where the credential travels, as a bearer value in the `Authorization` header, and masks the secret:

```text
Authorization: Bearer <REDACTED>
```

The stated redaction covers API keys. Request and response bodies are part of what the flag prints, so a trace includes the content you sent and the content you received.

**"A trace tells me everything an endpoint supports."** A trace records one exchange: the request that was made and the response that came back. Parameters you did not use are not explained in it. For the full picture of an endpoint, turn to the Claude API reference, which covers every resource the CLI exposes and describes endpoint-specific parameters, request fields and response schemas.